# Questions and Answers for Leads Planning a Claude Cowork Pilot

The answers below draw on Anthropic's guide "Deploying Claude across your organization."

**How many teams should take part?**
The guide recommends two or three champion teams rather than one. A lone team is one data point, and a handful lets you tell the pattern apart from the team.

**Which teams make good champions?**
Look for a motivated lead who is already experimenting with AI. The guide expects such teams to find real use cases faster than a top-down mandate.

**What might Legal, Finance or Sales try first?**
For Legal, the suggestion is NDA review and redline against the team's playbook, measured by review turnaround time and queue depth. Finance can try variance analysis with root-cause commentary and watch time from close to narrative and analyst hours per cycle. Sales can begin with pre-call research and brief generation, judged by prep time per call and rep-reported confidence.

**What if a department cannot identify a first task?**
It can give Claude Cowork its recent intake, such as tickets, requests, email volume or whatever system holds the queue, and ask Claude to categorize the work and report where the time goes. The guide counts this as a Level 1 task, its label for handing over real work and getting a finished deliverable back. Anthropic's Legal team ran the exercise on 742 Jira tickets, and the analysis reshaped how it structures intake.

**Has a customer reported a result?**
Matt Benyo, Jamf's Director of AI Initiatives, spoke about a performance review skill that Jamf built. He said that Claude Cowork delivered in 45 minutes what would have required a team of engineers building a custom React app, and he called it "more adaptive than anything we would have built."